Tab completion was the goal. Farid builds a chess-lesson generator on the Claude API, and he wants his shell to suggest setting names whenever he edits a saved `ant` CLI sign-in. To fill in the suggestions, he needs the exact list of settings that can be written.

A saved sign-in is a profile, and `ant profile set` is the command that edits it. Its writable keys are these six:

- `workspace_id`
- `base_url`
- `organization_id`
- `scope`
- `client_id`
- `console_url`

A completed command looks like this:

```bash
ant profile set workspace_id wrkspc_01... --profile other-ws
```

One of the six deserves a reminder in Farid's notes. Writing `workspace_id` stores the target workspace in the profile config without rebinding credentials that already exist, so `ant auth login` has to run again under that profile before the token covers the new workspace.